Code that needs a name for an HTTP transport or proxy type while using the `anthropic` Python SDK 1.x takes it from the `httpx2` package, the `httpx` fork that 1.x is built on. A transport is `httpx2.BaseTransport`, where 0.x code wrote `anthropic.Transport`. The async variant is `httpx2.AsyncBaseTransport`, in place of `anthropic._types.AsyncTransport`. For proxies, `httpx2.Proxy` takes over from `anthropic.ProxiesTypes` and `anthropic._types.ProxiesDict`. All four old names were removed, so leftover references break.